# Nullable, optional and paired fields in planning and task outputs

Each built-in tool in the TypeScript Agent SDK has an output type, and the planning and task-tracking tools show three patterns that a consumer must handle differently.

The first pattern is the nullable field, which is always present but may hold `null`. `TaskGet` returns the full record of a task under `task`, with `id`, `subject`, `description`, `status`, `blocks` and `blockedBy`. If no task has the requested ID, `task` is `null`. `ExitPlanMode`, which reports the plan state after Claude exits plan mode, has a nullable field as well: `plan` is typed `string | null`.

The second pattern is the optional field, which may be left out. Besides `plan`, the only required member of `ExitPlanModeOutput` is the boolean `isAgent`. The strings `filePath` and `requestId` and the booleans `hasTaskTool`, `planWasEdited` and `awaitingLeaderApproval` are optional.

The third pattern is the before-and-after pair. `TodoWrite` returns `TodoWriteOutput`, in which `oldTodos` is the previous task list and `newTodos` is the updated one. Items in both arrays share one shape: `content`, `activeForm` and a `status` drawn from `"pending"`, `"in_progress"` and `"completed"`.

```typescript
type Todo = {
  content: string;
  status: "pending" | "in_progress" | "completed";
  activeForm: string;
};

const countDone = (list: Todo[]) =>
  list.filter((t) => t.status === "completed").length;
```

Applying `countDone` to `oldTodos` and then to `newTodos` shows how the number of completed items moved in one call.

Whether these task outputs appear at all depends on the model. In Claude Code v2.1.268 and later, bundled in the SDK from v0.3.268, `TodoWrite`, `TaskCreate`, `TaskGet`, `TaskUpdate` and `TaskList` are defaults only on Claude Opus 4.7, Claude Sonnet 4.6, Claude Haiku 4.5 and earlier models. All other models, and model IDs unknown to Claude Code, lack them until you opt in. `TodoWrite` is provided instead of the four Task tools when `CLAUDE_CODE_ENABLE_TASKS=0` is set.